A news archive tags old articles with message batches on the Claude API. Its Go status script should print every batch, but it shows only the first handful, and the developer has started writing code to request the rest by hand.

List endpoints are paginated, meaning results arrive one page at a time. In the Anthropic Go SDK, the `.ListAutoPaging()` methods return an iterator that walks the items of all pages and fetches further pages as needed:

```go
iter := client.Messages.Batches.ListAutoPaging(context.TODO(), anthropic.MessageBatchListParams{
	Limit: anthropic.Int(20),
})
for iter.Next() {
	batch := iter.Current()
	fmt.Println(batch.ID)
}
if err := iter.Err(); err != nil {
	panic(err.Error())
}
```

`iter.Next()` advances, and `iter.Current()` returns the item. The check of `iter.Err()` belongs after the loop, where it reports any error from the iteration.